Creating an Admin API key is not possible while a Claude Console account is an individual account. If the developer's company has a Claude Console organization, the Admin API, including the legacy Usage and Cost API endpoints, can be used with it. Otherwise the account holder first sets up an organization in the Console, and the place for that is the Organization settings page (`platform.claude.com/settings/organization`).